The m5-onboard skill ships in the cwc-makers plugin for reference, but the plugin is not where its code runs from. The executable scripts and the `buddy/` app bundle live in a local clone of https://github.com/moremas/build-with-claude, and the plugin's `/maker-setup` command creates that clone. Every `scripts/*.py` invocation has to be run from inside the clone's `onboard/` directory. Doing so lets the `--apps buddy` option resolve to the sibling `buddy/device/` payload, as in this provisioning command:

```
python3 scripts/onboard.py --apps buddy
```